### No errors in the logs, so my settings were honored?

*We request a specific effort level and thinking type, and our fallback responses come back without errors. I take that as proof the second model used them.*

A clean response proves nothing here. In server-side fallback, the beta Messages API feature that reruns a refused request on another model, a fallback model may not support the effort level, thinking type or fast mode you asked for. In that case it uses its own default, and the API returns no error.

To know when this could apply, check whether a fallback model ran: look for a `fallback_message` entry in `usage.iterations`, and read `model` on the response to see which one answered. If those settings matter to your app, test each model you name in `fallbacks` before relying on it.